**Late result position on a message thread**

A late result, the result that an application sends for an async tool call made earlier, has a required position when it travels on a continue request (any request after the one that created a Claude Messages API message thread). It belongs in the request's first message, ahead of any text in that message. Placed somewhere else in `messages`, it can trigger either a 404 error or the `unexpected tool_use_id` error.